**First week on a team that uses Claude Platform on AWS. Every tutorial I've followed says to grab a key from the Claude Console's API keys page. Same thing for us?**

No, your setup is the exception. Claude Platform on AWS uses its own API keys, and you create them in the AWS Console.

Those tutorials describe Developer API keys, the secrets that you create on the API keys page in the Claude Console (`platform.claude.com/keys/api-keys`) and send with each request. They come in personal, service account and legacy workspace types. For your team's work, go to the AWS Console for the key, and follow the API key authentication instructions for Claude Platform on AWS to send it with requests.